Study sessions in an exam-revision app run for hours. To stop the history from growing without limit, the client removes the oldest exchange before each Claude API call. Once trimming begins, every reply is slow to start.

Client-side trimming on every turn restarts the prompt cache on every turn, because it edits what was already sent. The prompt cache is what lets a call skip reprocessing earlier content.

Two server-side features shrink history with fewer restarts. Context editing clears older content, and server-side compaction summarizes it. Each restarts the cache only when it clears or summarizes.

With context editing, each clear restarts the cache at that point, so the app should clear enough at once to make each restart worth it. The developer also checks recall on the app's eval, its graded test cases, to see whether Claude still answers correctly about earlier material.